Skiers open a resort app and see a morning briefing assembled from trail reports that the server fetched overnight. Later in the day they ask free-form questions, and those need whatever report is newest. The developer wants both features to show which report an answer came from.

The Claude Messages API accepts `search_result` blocks, which hold citable text with a `source` and `title`, in two places. For the briefing, the blocks go directly into the user message as top-level content, the route meant for pre-fetched or cached content. For daytime questions, a custom tool fetches reports at runtime and returns the blocks inside a tool result, which is how a dynamic RAG (Retrieval-Augmented Generation) application is built.

Either way, a supported model such as `claude-sonnet-5-6` cites the reports automatically once each block sets `"citations": {"enabled": true}`. Citations are off by default.